**`tool_choice` and mid-loop changes: two tool-use causes of missing thinking**

`tool_choice` set to `any` or to a named tool forces a call, and the Claude API response then starts with that call, so it has no thinking block. The alternative is `auto`, with the prompt saying when to call the tool. The second cause is a change to the thinking setting during a tool loop, after which the API can drop thinking for that request without raising an error. Make such changes between turns.